To test whether a trial's conclusions survive different assumptions about missing outcomes, a protocol can bracket the result with a conservative worst-case analysis (intervention = worst, control = best) and an optimistic best-case analysis (intervention = best, control = worst). It can also analyze observed outcomes alone, assuming data are missing completely at random (complete case, MCAR); search for the assumptions that would change the conclusions (tipping point); and, if missingness may be informative, model outcomes by missingness pattern (pattern-mixture). These five sensitivity analyses come from Anthropic's clinical-trial-protocol skill in the anthropics/life-sciences repository.